Before a Monday stand-up, the backend developer of a fitness-coaching app wants to see how many tokens the company used on each day of one week, straight from a terminal.

The legacy Usage and Cost API, supported for Claude Console organizations, answers with one request to its usage endpoint:

```bash
curl "https://api.anthropic.com/v1/organizations/usage_report/messages?starting_at=2025-01-08T00:00:00Z&ending_at=2025-01-15T00:00:00Z&bucket_width=1d" \
  -H "anthropic-version: 2026-10-21" \
  -H "x-api-key: $ANTHROPIC_ADMIN_KEY"
```

Two query parameters mark the period: `starting_at` opens it and `ending_at` closes it, here 7 days apart. With `bucket_width=1d`, the usage is aggregated per day. The Admin API key travels in the `x-api-key` header, and a key scoped to one workspace won't work. Should this one-off check grow into a new integration, the developer should build it on the Usage and Cost Analytics API (beta) instead.